Before implementing a call to a Zoom QSS API endpoint such as `GET /metrics/meetings/{meetingId}/participants/qos_summary`, a developer should look up the exact scopes on that operation's page in the Zoom API Hub. Scope names are set for each operation individually, and they are frequently granular. This warning comes from the notes of `qss.md`, the QSS reference in the Zoom plugin for Claude in the anthropics/knowledge-work-plugins repository.